**Pass-or-fail checks in Claude Code**

A check, in Claude Code, is something Claude can run that comes back pass or fail. It lets Claude close the loop by itself: Claude makes the change, runs the check, reads the output if something broke, fixes the problem, and runs the check again. You don't have to watch while that happens. Without a check, Claude stops once the work looks done, which leaves you acting as the test suite, and each mistake stays in place until you happen to notice it.